Priya runs the software for a freight brokerage, and her assistant built on Claude stalls whenever it asks her app for a carrier quote that takes a long time to come back. Other lookups it could be doing sit untouched until the slow one finishes.

Anthropic announced async tools for the Claude API to address this kind of stall. With async tools, an app can tell Claude that a tool is still running and send the result later. Claude can then keep working while it waits, instead of stopping for each tool. For Priya, the slow quote no longer has to hold up the rest of the job.

Async tools work with Claude Opus 4.8 and newer models. They are generally available on the Messages API and in public beta on Claude Managed Agents, but not in batch requests, or to some organizations and platforms.